A photography teacher has looked back over a dozen projects and noticed that his choices about what to give AI seem to fall into a few recurring patterns. He lacks words for them and wonders whether other people's choices cluster in the same way. Claude Academy's AI Fluency for Creative Work course says that they tend to: Delegation decisions collect around five recognizable roles.

Delegation, in this course, is the process of Problem Awareness, Platform Awareness and Task Delegation that ends in assigning work. The Delegation and Diligence lesson teaches that process and points ahead to the five roles. The lesson that follows it provides the vocabulary for them and asks where your own practice already sits. The teacher would continue to that next lesson and compare his past projects with the roles it describes.